**Q: If my policy hook's `verify` step exits 1 in the claude-quickstarts OpenShell demo, the agent's files are kept and only the policy is swapped, correct?**

No, exit 1 loses the files. The program set in `ON_WORK_HOOK` gets a `verify <file>` call before a stopped sandbox is restarted or a running one reused, and right after a new one is created. `<file>` holds the policy that the gateway, the local NVIDIA OpenShell service that creates sandboxes, reports for it.

Exit 0 means the sandbox is used. Exit 1 deletes it, `/workspace` included, and makes a new one. The exception is a sandbox that was just created: if it gets 1, the session is refused instead. Any other exit code refuses the session.